A freelance translator, Jonas, has a morning digest widget that Claude for iOS made, and a scheduled task fills it. After he connects a new app to Claude, items from that app appear in the digest, though he never tapped "Allow."

This is how such widgets work. A custom Claude widget that gets an app's content from a scheduled task or a chat doesn't ask for permission. A scheduled task can use most apps connected to Claude, including ones connected later.

To stop new content, Jonas deletes the task. Deleting the widget removes its content from the widget, but copies may still exist in other places, such as the chat where he made it. Custom widgets are in beta on the Pro, Max, and Ultra plans.